**Claude B gets different work for new and existing Skills**

Claude B is the Claude instance that has an Agent Skill loaded and puts it to use. What the developer hands it depends on the Skill's stage. For a newly created Skill, Claude B is a fresh instance and is tried on related use cases, meaning tasks similar to the one the Skill came from. For an existing Skill that is being improved, Claude B receives actual tasks from real workflows rather than test scenarios.